**The three-phase approach to financial analysis in Claude**

The three-phase approach is the structure that Claude Academy's tutorial "Financial analysis workflows with Claude" recommends for finance work in Claude. Its phases are Retrieve, Analyze and Create. Retrieve pulls data from integrated sources. Analyze works through that information to generate insights. Create turns the results into professional deliverables for decision-making. The sequence mirrors traditional analytical workflows, and it is meant to keep an analysis complete while staying flexible enough for different analytical objectives.